**Troubleshooting: an employee can't use Claude in Chrome**

*Applies to Team and Enterprise organizations. Claude in Chrome is the browser extension through which Claude reads, clicks, and navigates websites.*

**Symptom: "I have Claude Cowork, but I can't use Claude in Chrome."**

Cowork access doesn't carry over. Claude in Chrome has a permission of its own, separate from Claude Cowork, and it does not inherit what a user is allowed to do in Cowork. Check the two settings that control it:

1. The organization-level toggle, **Enable for your team**, in Organization settings > Claude in Chrome.
2. The per-role capability, which admins can grant or withhold. This setting applies to Enterprise organizations that use custom roles, so look at whether the employee's role has been granted it.

**Symptom: the extension is installed and permitted, but the company network is restrictive.**

Review what the network allows. The extension's chat traffic goes through the Claude endpoints your organization already uses:

```
claude.ai
api.anthropic.com
platform.claude.com
```

Whatever network controls you have placed on these three endpoints apply to Claude in Chrome as well.

Chat traffic is not the only connection. The extension also reaches the bridge endpoint that Claude Desktop uses, along with standard telemetry services:

```
wss://bridge.claudeusercontent.com
```

In a restrictive network environment, allow the bridge and telemetry connections too.